When a Claude scheduled task that used to ask before using a Google Drive tool stops asking, an earlier standing approval can be the cause. Undoing it takes three steps: open the scheduled task, switch its approval mode to **Manual**, and clear whatever approval appears under **Always allowed**. The standing approval comes from having answered one of Claude's requests with **Allow for all scheduled runs**, which lets subsequent runs use that Google Drive connector tool unprompted.